The MAIA connector for Claude links Claude to MAIA, a geospatial research engine that builds answers about U.S. places as projects with a map and a table. Through the connector, a user can start a project for a county and send follow-up requests. During a run, the user can answer MAIA's questions and approve larger steps. The connector also lets the user check progress and review the layers and views of their projects.